**Parent and duration of `anthropic.session.turn`**

`anthropic.session.turn` spans appear once per agent turn in an OpenTelemetry trace of a Claude Managed Agents session, alongside a span for each Sessions API request. When a request starts a turn, as `sessions.events.send` does when it delivers a user message, the turn span becomes a child of that request's server span. The turn isn't bounded by its parent: it can keep running after the server span has ended.